**`cost.requests` went null on every row after I changed my grouping. Bug?**

That's expected if you added `cost_type` or `token_type`. On `GET /v1/organizations/analytics/cost`, part of the Usage and Cost Analytics API (beta), specifying `group_by[]=cost_type` or `group_by[]=token_type` makes `requests` `null` on all rows. Those dimensions split rows by cost type and split token cost by token type. A row's `cost` object then looks like this:

```json
{
  "currency": "USD",
  "amount": "41280.000000",
  "list_amount": "51600.000000",
  "requests": null
}
```

Either dimension alone triggers the `null`. For request counts, send a separate query that leaves out both, or read `usage.requests` from `GET /v1/organizations/analytics/usage`.